**Comparing three document-writing skills in Notion Memory**

The Notion Memory plugin, listed in the Claude marketplace, uses Notion to give Claude long-term memory from one session to the next. Three of the skills that come with it write documents into Notion. Going by the plugin's listing, they differ in where their material comes from and in what they produce.

| Skill | Draws on | Produces |
|---|---|---|
| notion-knowledge-capture | Conversations, discussions and chat context | Structured documentation pages, saved to places such as wikis |
| notion-meeting-intelligence | Context gathered from Notion, enriched with Claude research | An internal pre-read and an external agenda, both saved to Notion |
| notion-research-documentation | Multiple pages found by searching the user's Notion workspace | Comprehensive research documentation, saved as new Notion pages |

**Inputs.** With notion-knowledge-capture, the raw material is the chat itself: the skill captures insights, decisions and knowledge from the conversation and formats them appropriately. The other two skills start from content that is already in Notion. For notion-research-documentation, that means a search across the workspace followed by a synthesis of findings from several pages. For notion-meeting-intelligence, it means collecting Notion context and then adding Claude research to it.

**Outputs.** Meeting intelligence is described as creating a pair of documents, one internal and one external, as preparation for a meeting. Research documentation writes its results to new pages, and knowledge capture turns a discussion into structured pages.